Before her nonprofit's fundraising team takes on an AI agent, Sofia has fifteen minutes on the staff meeting agenda. She wants discussion questions sharper than "how does everyone feel about AI?"

Claude Academy's course "Building Effective Human-Agent Teams" suggests two reflection questions:

- Which recurring job on your team has no clear owner today?
- Who on your team would say yes or no to an agent's unrequested proposal?

The first connects to the course's principle of clear roles, under which every human and agent has a defined role. Sofia's team realizes that nobody owns the monthly donor thank-you notes. The second matters because an agent that knows the team's goal becomes more proactive and can bring work that nobody asked for. Her team agrees that the development director would accept or decline such proposals.